**Questions and answers on the Zoom plugin's Contact Center reference**

*Where is the reference?* It is the file `skills/rest-api/references/contact-center.md` inside `partner-built/zoom-plugin`, the Zoom plugin in Anthropic's knowledge-work-plugins GitHub repository. It inventories Zoom Contact Center API endpoints by tag, all under the base URL `https://api.zoom.us/v2`.

*How large are the tags from Flows to Operating Hours?* Inboxes has 18 operations, Operating Hours 14, Flows 11, Logs 5, Notes 4 and Messaging 1.

*What is the single Messaging operation?* It sends a message: POST to `/contact_center/messages`, operation ID `SendaMessage`.

*Does the Logs tag include any method other than GET?* It does not. Its five endpoints return voice call logs (`/contact_center/voice_calls`, `listVoiceCall`), SMS logs (`/contact_center/sms`, `listSMS`), message history (`/contact_center/messaging/messages`, `getMessageHistory`), email message history (`/contact_center/email/messages`, `getEmailMessageHistory`) and work item message history (`/contact_center/work_item/messages`, `getWorkItemMessageHistory`).

*Who can be given access to an inbox?* Users and queues can, through two parallel paths that take the same three methods:

| Method | `/contact_center/inboxes/{inboxId}/users` | `/contact_center/inboxes/{inboxId}/queues` |
|---|---|---|
| GET | `listInboxUsers` | `listInboxQueues` |
| POST | `assignInboxUsers` | `assignInboxQueues` |
| DELETE | `unassignInboxUsers` | `unassignInboxQueues` |

GET shows who has access, POST assigns access and DELETE takes it away. These six access operations make up a third of the 18 in the Inboxes tag.